`agents/grader.md` is one of the subagent instruction files in skill-creator, a skill for creating and improving skills that Anthropic publishes in the claude-plugins-official GitHub repository. The skill's SKILL.md summarizes its subject as "How to evaluate assertions against outputs". It sits in the `agents/` directory beside `agents/comparator.md` and `agents/analyzer.md`, and Claude is told to read it when it needs to spawn the corresponding subagent.